**Writing a "do not touch" list for our infra team. What goes on it for a drained EFS bucket?**

*Amazon S3, Enterprise Frontier Safeguards (EFS) customer-owned storage. The Claude Console shows Draining.*

List five items: the bucket, its versioning, its lifecycle rules, its KMS key, and its IAM roles. All of them stay in place for as long as the status reads **Draining**, the status of a bucket that a workspace used earlier and no workspace uses now.

Add one escalation rule. If the team finds that the storage destination can't be deleted, they should talk to your Anthropic account team before removing Anthropic's access. That case is certain on Claude Platform on AWS, where a destination that a workspace has used can't be deleted. EFS is in beta.